`stop_details.type` can mark a Claude Managed Agents turn as refused entirely on its own. When its value is `refusal`, treat the turn as declined whatever `stop_reason.type` holds. The reverse is also true, since `stop_reason.type` can be the lone indicator. The Python function below consults `stop_details` even after the stop reason shows no refusal:

```python
def was_refused(stop_reason, stop_details):
    if stop_reason["type"] == "refusal":
        return True
    # Not settled yet: stop_details can still show a refusal
    return stop_details is not None and stop_details["type"] == "refusal"
```